More than 100,000 users at more than 1,000 companies is the scale that Anthropic's case study reports for a spreadsheet tool that started out as a consumer app. Those users span consumers, ad agencies, hedge funds, and management consulting firms. The product is Shortcut, an AI-powered tool built by the research lab Fundamental Research Labs.